A freelancer sells a document-sorting template that customers deploy into their own AWS accounts. The setup guide recommends Claude Platform on AWS for everyone, and the freelancer wants to know whether any buyer should be sent elsewhere.

Three cases call for Claude in Amazon Bedrock. The organization requires FedRAMP High, it needs AWS to be the sole data processor, or it needs Claude to be operated by AWS. The first two arise for some organizations in regulated industries.

Claude Platform on AWS is reached and billed through AWS, but Anthropic operates it and is the data processor for inference inputs and outputs. Bedrock runs entirely on AWS-controlled infrastructure, with AWS as the operating party. The guide should list the three conditions up front and direct buyers who meet any of them to Bedrock, through `bedrock-mantle` or `bedrock-runtime`.